**Getting an answer in one call after a refusal**

A model sometimes declines a request, and a developer may want a second model to try without sending another call or writing code to resend it. On Claude Platform, the Messages API can do that second attempt itself and hand back one response that names the answering model. The user waits for one round trip only. The feature that provides this is called server-side fallback, and it is currently in beta.